**Staffing question: once we're on EFS, who actually looks at whatever gets flagged? I assumed Anthropic handles that part.**

Your own team does. With Enterprise Frontier Safeguards (EFS, in beta), Anthropic Human Review is always off, so Anthropic's specialized review team doesn't review the findings. People at your organization review them.

Detection is still automated and still Anthropic's. Automated safety monitoring is the set of automated systems that look for patterns of misuse across many requests. Under EFS, these systems analyze data stored in your cloud account, and no person sees your content at that step. You can't add your own classifiers to the monitoring, so plan for reviewers at your organization who handle what it finds.